**Q: Beginner question about the `configs` object in Claude's MCP toolsets: what goes on the left and right of each entry, and must the names match real tools?**

On the left is a tool name; on the right is a configuration object for that tool. In a toolset for the beta MCP connector it looks like this:

```json
{
  "type": "mcp_toolset",
  "mcp_server_name": "google-calendar-mcp",
  "configs": {
    "search_events": {"enabled": false}
  }
}
```

As for matching, the API does not insist on it. A key naming a tool that the MCP server lacks is accepted rather than rejected, because a server's tools can change. That tolerance means you should compare your keys against the server's real tool names yourself.